"Give the reason, not only the request" is advice for prompting Claude Fable 5, which tends to perform better when a prompt states the intent behind what it asks. A template for it:

```text
I'm working on [the larger task] for [who it's for]. They need [what the output enables]. With that in mind: [request].
```

Stated intent spares the model from inferring the purpose itself and lets it link the task to relevant information. It matters especially for long-running agents that draw on multiple workstreams.